**Q: Claude Code's privacy mod skips reading scripts on lines that "only touch files". What qualifies?**

Every command on the line must start with git or another of the `TOUCH_WORDS`: `gh`, `cat`, `sed`, `mv`, `chmod`, linters, formatters, test runners, `Get-Content`. Plain `VAR=value` assignments and one `python -m`, `uv run`, `npx` or `bunx` may come first. Only a bare word counts, so `./cat` doesn't. Constructs such as a backtick, `$(` other than `$(cat <<`, `<(`, `>(`, `@(` or `<<<` remove the exemption. Any other line has its named scripts checked for the account's email address plus a word declaring who is calling. This line is therefore refused when `fetch.py` holds both:

```
mv fetch.py g.py && python3 g.py
```